**Q: The date in the Claude Desktop older-servers notice doesn't match what I wrote down from the changelog. What's the real deadline?**

Have your servers ready by January 4, 2027. That date replaces any other date shown in the notice "Claude may stop connecting to some older servers" or in the changelog. It is the deadline for the HTTPS and SSH servers that Claude reaches with commands such as `curl`, `git`, and `ssh` in chats and tasks, on Claude for Government and Claude Desktop on third-party (3P). Hosts for SSH remote sessions are a different matter. They have a separate notice with different requirements and dates, so look those up in the changelog instead of applying January 4, 2027 to them.